# Test plan for a harness that uses on-demand compaction

These assertions suit any client of the Claude API that sends `"compaction": {"type": "summarize"}` under the beta `compact-2026-09-04`. The response to such a request holds a `compaction` block, a signed summary that replaces the messages that were sent. The messages after the summarized range are the kept turns.

1. **One block per request.** Count the `compaction` blocks in `messages`. More than one returns a 400.
2. **The block always leads.** On every request after the swap, the block comes first in the history.
3. **A second compaction replaces the first.** The new `compaction` request starts with the current block, and later requests send the newest block alone.
4. **No `context_management` beside `compaction`.** Fail the test if one request body contains both fields.
5. **No summarized message comes back.** Assert this in your own code, since the API may let the duplicates through with no error. The model would see that content as a summary and again word for word. On a model with preserved thinking, where replayed `thinking` blocks are verified against the conversation before them, the thinking inside those messages and after them turns invalid.
6. **The summarized range is frozen while the summary is written.** Snapshot the messages when the compaction request is sent and compare at the swap. Those messages are no longer transmitted once the block leads, but the API still checks the kept turns against them as they stood when the compaction request was sent. A cleanup pass that rewords one in the meantime must fail the test.